Which client name appears in a collector's access log when the Claude API exports OpenTelemetry spans to it? All of the API's requests to an OpenTelemetry destination (the OTLP/HTTP endpoint set up to receive spans) identify themselves with one user agent, so a log that records that header shows the same value each time. The header reads `User-Agent: Claude-Platform`.